The product lead at a company selling scheduling software hears the same request from business customers: their admins want to grant the tool to all employees in Claude at once. He asks his engineers whether a smaller vendor can offer that.

According to Anthropic's announcement of June 18, 2026, any identity provider or MCP provider can add support for enterprise-managed auth. An MCP provider is a company whose tool connects to Claude through the Model Context Protocol, and enterprise-managed auth lets admins provision such connectors through their identity provider. The way to add support is to implement the open extension to the MCP authorization spec, named Enterprise-Managed Authorization. At the launch, Anthropic also invited providers to submit interest to join the beta.